Sending Claude an edited tool result from Python takes three steps in the loop of the Anthropic Python SDK's beta tool runner. First, on a turn that stopped with `"tool_use"`, fetch the user-role dict of results through `generate_tool_call_response()`. Second, change the `tool_result` blocks in its `"content"` list. Third, add the assistant message and the modified response to the history yourself so that the original is not appended automatically. The call for that last step is `runner.append_messages(message, tool_response)`.

```python
for message in runner:
    if message.stop_reason == "tool_use":
        tool_response = runner.generate_tool_call_response()
        if tool_response is not None:
            for block in tool_response["content"]:
                if block["type"] == "tool_result":
                    block["cache_control"] = {"type": "ephemeral"}
            runner.append_messages(message, tool_response)
```